Keeping model traffic off the public path is possible in a Terraform deployment of the Claude apps gateway on AWS ECS Fargate, where all egress otherwise goes through the NAT gateway. Internet egress remains necessary for the identity provider, but Bedrock calls can be rerouted. According to the module's README in anthropics/claude-code, the operator sets the upstream's `base_url` in the gateway config to an interface VPC endpoint they create for `bedrock-runtime`.